Lena runs operations at a design agency and has half an hour between meetings to set up Claude in the company's Slack. She wants to know where the work happens and what she loses if she's interrupted.

Claude Tag requires a Team or Enterprise plan, and pairing requires an Owner of the Claude organization. Nearly every setup step runs on one page: Organization settings › Products › Claude Tag in claude.ai (claude.ai/admin-settings). The exceptions are two moments in Slack itself, installing the app and sending the connect message, plus installing the Claude GitHub App if you connect GitHub.

The pairing, which links the Claude organization to the Slack workspace, is saved if Lena leaves the page. Her choices on the Launch step aren't saved, so she should finish that step in one sitting or expect to make those choices again.